**Why credential changes never appear in a sync plan**

Add a credential to a Managed Agents vault with an SDK or `ant beta:vaults:credentials create`, and the file-based plan shows no difference, because credentials are neither read nor compared. The file governs only the vault's creation and renaming. The secrets can still be lost through the same tool, though: a pruned vault is archived, and its secrets are purged as a result. Both behaviors belong to `ant apply` in the Anthropic CLI, and the destructive one is triggered by its `--prune` flag.